**Three ways Anthropic can obtain an issuer's signing keys**

Verifying the signature on a JWT used for workload identity federation requires the OIDC issuer's signing keys, and the Claude API offers three ways to get them. Anthropic can resolve them through OIDC discovery, fetch them from a fixed JWKS URL, or use a static key set that you supply. The matching `type` values are `discovery`, `explicit_url` and `inline`, and OIDC discovery is the default when nothing is specified at creation. The choice is made in the `jwks` field of the Create Federation Issuer request body.